**I'm writing a generic handler for the compliance feed. Which fields show up across different event types?**

Activities from the Compliance API's `GET /v1/compliance/activities`, such as `parent_organization_settings_updated`, `payment_method_updated`, `pending_share_created`, `phone_code_sent` and `platform_agent_created`, share a common set. Each has a `type` naming the activity and an `actor`, which can be an `APIActor`, `UserActor`, `UnauthenticatedUserActor` or one of nine other actor kinds. The fields `id` and `created_at` are optional strings, while `organization_id` and `organization_uuid` are optional strings that may be null. Beyond those, each type adds its own fields, like `agent_id` on `platform_agent_created` or `invitee_email` on `pending_share_created`. Handle the shared fields once, then switch on `type` for the rest.